**Q: What if we don't have the Investigator's Brochure finalized yet? Can the clinical-trial-protocol skill still list it in the references?**

Yes, the entry can be marked TBD. Step 4 of the clinical-trial-protocol skill in Anthropic's anthropics/healthcare repository has an intervention documentation category of 2-5 references. It covers the manufacturer's Investigator's Brochure or IFU (Instructions for Use), given with version and date, and the device's technical specifications. The templates are:

```
- [Manufacturer]. [Drug/Device Name] Investigator's Brochure/IFU. Version [X]. [Date]. [Mark TBD if needed]
- [Manufacturer]. [Device Name] Technical Specifications. [Date]. [Mark TBD if applicable]
```

Both lines carry the TBD option, so Claude can flag an entry whose details are still to be determined.